For months, a product manager at a software company has watched his team's AI demos impress people in review meetings and then stall before reaching customers. He would like to hear from someone at another company who took early experiments all the way to a working product.

Tony Chang, AI Studio Product Lead at Asana, tells that story in the on-demand claude.com webinar "How Anthropic and Asana transform work at scale with AI agents." Chang shares Asana's real-world journey from early AI experimentation to production-ready AI systems. The webinar lists this topic as "From experimentation to scale" and describes it as Asana's evolution from early AI prototypes to AI Studio success with agentic workflows, meaning workflows carried out with AI agents. The product manager can watch Chang's part for an account of the move from prototype to production.